**My terminal emulator grabs Alt+Enter for itself. Any other way to break a line when messaging an agent?**

*This is in `ant beta:sessions connect`, attached to a Managed Agents session. I want to write two paragraphs in one message.*

Use Ctrl+J. The input line of this `ant` CLI view has two bindings for a newline, Alt+Enter and Ctrl+J, and neither one sends anything. Write the first paragraph, press Ctrl+J, and continue typing.

Plain Enter is the key to hold off on until you have finished, because it submits the whole input to the session as a `user.message` event. Pressing it between paragraphs would deliver the first one as a message of its own.